An MCP server that a self-hosted Claude Managed Agents session can't reach doesn't stop the session, which carries on without that server's tools. Reconnecting starts with correcting the connection or authentication failure. If the MCP server is inside your network, confirm that your Managed Agents server is allowed to reach a private address. Then send the session a message, because most failed connections are retried on each turn.